Whenever a release misbehaves, the team behind a car-rental company's fleet assistant returns to the previous deployment revision. The habit works well until the week they replace the credential on the MCP tunnel that connects Claude Enterprise to their vehicle database.

Their Helm install names its connect token Secret in `tunnel.connectTokenSecret`. The connect token is what the tunnel client reads at startup, and the swap moved that value from an old Secret to a new one. Earlier revisions still carry the old name.

While the old token is active, going back is part of the procedure: if the new pods don't become Ready, the team keeps the old token, sets the old name again, and applies that change. Once the Owner (Owner or Primary Owner) has revoked the old token, the rule changes. From then on, they must not roll back to any revision that names an old Secret.